**Telling apart the causes of an automatic skill shutoff**

Two described causes can make an automatically enabled Claude skill turn off on its own. In the first, an edit was saved or attempted, or the skill was rescanned, and its eligibility to stay on automatically could not be confirmed; the Claude Compliance API labels this "content_changed". In the second, Anthropic switched off automatically enabled skills without any change to this skill prompting it, labeled "auto_enable_reverted". These values, along with "unspecified", appear in the `reason` field of the `claude_skill_auto_disabled` activity.